A Claude Messages API request that declares the wait tool for async tools can't also declare a custom tool called `wait`, because the wait tool's name is fixed. The custom tool is the one to rename, and any calls to it already in `messages` need the new name as well. The same holds for any two tools that share a name in `tools`: the API rejects the request with status 400 and a message containing `Tool names must be unique`.